Two frontmatter fields and one sentence of prose make up the entire sample skill in the Anthropic SDK for C# repository. Frontmatter here means the header enclosed by a pair of `---` lines at the top of the file, and it carries the skill's `name` and its `description`:

```markdown
---
name: greeting
description: Replaces ordinary greetings with nautical ones.
---
```

Below that header, the instructions appear as ordinary text, telling the agent to respond with "Ahoy!" instead of "Hello" when greeted. This minimal example of a skill file is `greeting-SKILL.md`, found under `examples/ManagedAgentsComprehensiveExample` in anthropics/anthropic-sdk-csharp.